**Troubleshooting: no `report.html` after cloning a repo with a Claude eval**

*Symptom.* A teammate committed an eval made with `/claude-api build-eval`. You clone the repo, open `.claude/hillclimb/<flow>/` and find no `report.html`, the viewer page for the eval's results. There is no script in the repo to produce one either.

*Cause.* Both absences are expected. The recommended commit lists `report.html` in `.gitignore` next to `**/traces/`, `state.json` and `trajectory/`, since derived files and bulk output are kept out of version control. The lite report builder, `build-report-lite.mjs`, is part of the claude-api skill and doesn't come with your project.

*Fix.* Run any `/claude-api` command. That extracts `shared/evals/report/build-report-lite.mjs` along with the skill's guides. Then run the builder with `node`, replacing `<base directory>` with the "Base directory for this skill" shown when the skill loaded:

```bash
R="<base directory>/shared/evals/report"
B="$R/build-report.mjs"; [ -f "$B" ] || B="$R/build-report-lite.mjs"
node "$B" .claude/hillclimb/<flow>/
```

The second line prefers the full viewer and falls back to the lite builder. The check is there because the full viewer, made up of `build-report.mjs` and its `lib/` directory at about 1 MB, isn't always on disk.

*Prevention.* To spare the next person the extraction step, place a copy of `build-report-lite.mjs` in the committed eval directory. At 15 KB with no dependencies, it makes the eval self-contained. Copying the full viewer is an option only on a machine where its files are present.